Priya is building a trip-planning chatbot in Python with two tools of her own, `get_weather` and `get_time`. Her code reads only the first tool request in each reply, so a question like "What's the weather and time in San Francisco?" gets half handled.

What she is seeing is parallel tool use in the Claude Messages API. It is on unless `disable_parallel_tool_use` is set, so one assistant turn can contain several `tool_use` blocks, each a request to run a tool. The Claude Cookbook notebook "Encouraging parallel tool calls with a batch tool" (published March 5, 2025) gathers them all with the Anthropic Python SDK:

```python
tool_calls = [block for block in response.content if block.type == "tool_use"]
```

The filter skips text and thinking blocks and returns a list, so the same line works when `claude-sonnet-5-5` asks for one tool and when it asks for several.